**I seem to remember the rebalance review in Claude for Financial Advisors flags any single holding over 10% of the household. Did I get that right?**

That matches the template. The portfolio-rebalance-review drift-analysis template in Anthropic's Claude for Financial Advisors plugin has a flag titled "Concentrated positions (above this review's 10%-of-household flag)". For each position above that threshold, it lists the position, its percentage and where it is held. It then states whether the position is within or outside the reference, meaning the IPS, model, target bands or tolerance the review measures against, or writes "no stated reference on file" when there is none. If no position crosses the line, the entry reads "none".